**Is there anything in the Claude marketplace for working with Dataproc? And would it run somewhere remote or on my own machine?**

Yes. The Claude marketplace on claude.com lists a plugin named Dataproc, and its description reads "Manage Dataproc clusters and jobs." Both kinds of resource, clusters and jobs, fall within what the plugin is described as managing.

As for where it runs, the plugin includes a connector, also called Dataproc, and the listing marks that connector as "Runs on your computer." The connector therefore operates on your own machine. The listing page, at claude.com/marketplace/plugins/dataproc, has an "Add to Claude" link.